Data transformation AWS Lambda functions that had taken three to five days to write by hand took under an hour once an internal subagent, connected to an MCP server, generated them from a specification. This was the most concrete of several reusable Claude assets at one payments company. Others were an encoded pattern for Java service and test scaffolding, and subagents that passed modernization approaches to later teams. Anthropic's case study credits these assets to engineers at Satispay.